**I assumed that to recheck my connectors in `regulatory-legal` I'd have to sit through the whole setup interview again. Is that so?**

No, there is a shortcut. Pass the `--check-integrations` flag to the plugin's `cold-start-interview` skill:

```
/regulatory-legal:cold-start-interview --check-integrations
```

With that flag, the skill (from the anthropics/claude-for-legal repository) tells Claude to skip the interview. Claude re-runs only the `What's connected?` check from Part 0, the opening part of the interview that deals with role and integrations. It then rewrites the `## Available integrations` table in the plugin's configuration file, `~/.claude/plugins/config/claude-for-legal/regulatory-legal/CLAUDE.md`.